**Self-check: which of these changes edits the conversation?**

All three scenarios use the Claude API with Claude Haiku 5.5. It has preserved thinking, as do Claude Fable 5.2, Claude Mythos 5.2, Claude Fable 5.1, Claude Mythos 5.1, Opus 5.5+ and Sonnet 5.5+ today. A `thinking` block's `signature` records the `system` prompt, `tools` and earlier messages, and a mismatch on replay drops later reasoning or fails the request.

**Scenario 1.** A coding agent reads its instruction file from disk on every request and places it in the first user message. The developer updates the file at lunchtime.

*Answer:* This is an edit, because the opening message differs from the one sent earlier. Other per-request values to look for in `system` or the first user message are the date or time, working directory, account or user line, git status, memory files, feature flags, model or client version strings, and token or turn counters.

**Scenario 2.** Pressing "read-only" replaces the system prompt and removes the write tools from the `tools` array.

*Answer:* Both in-place swaps are edits. The append-only form withdraws the write tools with `tool_removal`, offers them again later with `tool_addition`, and delivers the read-only instructions in an appended message. Plan mode follows the same pattern.

**Scenario 3.** A worker restarts overnight, loads the conversation from database rows, and constructs new message objects from them.

*Answer:* This can be an edit. The risk arises when the replay is rebuilt from database or ORM objects instead of the stored wire JSON, the messages as they crossed the API. A second check is whether the restart re-renders the system prompt or the opening message. A resume, a deploy or a new template version raises the same question.